**Q: The pages I generate with Claude Opus 4.6 have nice components sitting on a flat single-color fill. What wording gets rid of the flatness behind them?**

Use the backgrounds bullet from Anthropic's sample `<frontend_aesthetics>` system prompt, a snippet written to encourage better frontend design:

```text
- Backgrounds: Create atmosphere and depth rather than defaulting to solid colors. Layer
CSS gradients, use geometric patterns, or add contextual effects that match the overall
aesthetic.
```

It treats a solid color as the default to move past and offers Claude three routes to depth: stacked CSS gradients, geometric patterns, or contextual effects suited to the rest of the design. Gradients come with one caution from elsewhere in the same snippet, which names purple gradients on white backgrounds as a clichéd scheme to avoid. Backgrounds are one of four focus areas, alongside typography, color and theme, and motion.